Removing one of an organization's telemetry destinations requires its ID and a DELETE request to /v1/organizations/telemetry_destinations/{destination_id}. The result has its own type, `anthropic.BetaDeletedTelemetryDestination`, rather than the `anthropic.BetaTelemetryDestination` type used when a destination is read. In the Anthropic Go SDK, the beta method that performs the removal is `TelemetryDestinations.Delete`:

```go
client.Beta.Organization.TelemetryDestinations.Delete(ctx context.Context, destinationID string, body anthropic.BetaOrganizationTelemetryDestinationDeleteParams) (*anthropic.BetaDeletedTelemetryDestination, error)
```